Felix, a platform lead, added hooks to the JSON that he saved in the Enterprise Admin Console for Claude Code. Browsing the Team table on the Desktop usage page, he sees a label beside a colleague who says she updated Claude Code that morning.

The label is the **Hooks ignored** badge. While the saved JSON or any group's JSON has hooks, it marks a settings download by a Claude Code version before 2.1.336. The table shows a member's latest such download in two cases: when it's the member's last download, or when it came in the 24 hours before the last download. His colleague's old-version download can therefore still appear after she has downloaded with a newer version.

These downloads appear only while **Report desktop usage to this organization** is on.